# How to Add a Value to a Project Tag Key's List with the Claude API

A project tag key is one of an organization's named tags, and a key that works as a list holds the values that projects can choose from. These steps use the Claude API's beta organization endpoints.

**1. Look at the current list.** List Project Tag Values returns the values in order of their lower-case form.

```
GET /v1/organizations/apps/project_tag_keys/{project_tag_key_id}/values
```

**2. Send the value.** Add Project Tag Value uses the same path with a different method.

```
POST /v1/organizations/apps/project_tag_keys/{project_tag_key_id}/values
```

**3. Check `archived_at` in the response.** When the value is already on the list, the API returns it unchanged. An archived value is not revived by being added again, so this field is the one to inspect.

**4. Handle a refusal.** Three error codes, each with HTTP status 400, describe keys that cannot take the new value:

- `tag_key_not_list` means that the key accepts any value. For such a key the API neither lists values nor adds them, so steps 1 and 2 are both unavailable. An owner can switch the key to a list in claude.ai's settings.
- `tag_key_archived` means that the key itself is archived and values cannot be added to it. A project that has a value for the key can only remove it or send it back unchanged.
- `too_many_listed_tag_values` means that the list already holds the maximum number of active values. Archive some values in claude.ai's settings first, then add the new one.